`artifactsDesignSystemPlugins` ("Design systems") is a string-array managed-configuration key in Claude Desktop on 3P (third-party mode), available since version 5.11492.0. It lists the plugins that Claude may use as design systems in Design and Slides. Each entry has the form `name@marketplace`, and the first is the default. The key does nothing until Artifacts is on together with Design, Slides, or both. With the placeholder names below, `brand-kit` is the default:

```json
"artifactsDesignSystemPlugins": ["brand-kit@acme", "sales-kit@acme"]
```